**The teardown draft from Claude Cowork doesn't read like our usual briefs, and I can't tell which claims to double-check. Fixes?**

Each problem has its own fix. For format and tone, drop an example you like into the working folder, the folder Claude reads from and writes to. Claude matches the structure and voice of that example.

For review, add this line to your prompt:

```text
flag anything you're not confident about
```

The flags tell you where to look first when you go through the draft. The two practices can be combined in the same run, with the example sitting in the folder and the extra line appended to the teardown prompt.